**Discarding a dictated prompt in the Claude mobile apps**

*So I tapped the microphone in Claude on my Android phone, started rambling, and completely lost my train of thought halfway through. How do I back out without Claude getting that mess?*

Tap the "X" icon. When you use dictation (speaking a prompt so that the app turns it into text) in Claude for Android or Claude for iOS, two icons matter once you have spoken. The arrow icon sends the prompt, and the "X" icon cancels it without sending. Leave the arrow alone, tap "X," and your abandoned attempt is not sent to Claude. To try again, tap the microphone icon on the right side of the chat input field and speak your prompt.